**Q: I can't predict what people will ask my Claude Managed Agents helper to do. Wouldn't it be safer to enable web access just in case?**

Unpredictable work is the case where web access stays off. The agent toolset in Claude Managed Agents has two web tools, `web_fetch` and `web_search`, and a general-purpose or open-ended agent should have both disabled. Set `enabled` to true on one of them only when the job, as it has been described, needs the web. "Someone might want it eventually" doesn't meet that test. If you're building the agent for someone else, ship it with both tools off and tell them how to switch them on: change `enabled` to true on the matching tool config.